**`Notification` and `Stop` hooks during a wait for Claude Desktop**

The `Notification` hook, a command that the Claude Code engine runs on the host in a Claude Desktop SSH remote session, doesn't run for a tool call that is waiting for Claude Desktop's own check. Each such wait also delays the `Stop` hook. For a tool that `builtinToolPolicy` sets to `ask`, the delay can last up to a week.